A nonprofit's sole IT person looks after two pages that embed Zoom meetings, one on Netlify and one on Google App Engine. Staff want virtual backgrounds, and she needs to know where each host takes its header settings.

Virtual backgrounds in the Zoom Meeting SDK Web require SharedArrayBuffer, a web API for shared memory in JavaScript, which depends on two cross-origin isolation headers. The Zoom plugin in Anthropic's knowledge-work-plugins repository shows both configurations. On Netlify, she creates a `_headers` file in the publish directory:

```
/*
  Cross-Origin-Opener-Policy: same-origin
  Cross-Origin-Embedder-Policy: require-corp
```

On Google App Engine, the headers go under a handler's `http_headers` in `app.yaml`:

```yaml
handlers:
  - url: /.*
    static_files: index.html
    upload: index.html
    http_headers:
      Cross-Origin-Opener-Policy: same-origin
      Cross-Origin-Embedder-Policy: require-corp
```

These headers may break third-party iframes or content that lack CORS headers, so she should check any embeds afterward.